Some card-decline spikes need no code change at all. When a single card network is affected and most of the codes are issuer declines, the event is usually on the issuer's side, and the team only sends comms to support. A different outside cause, an upstream outage, is the usual reading when a lone processor spikes while its status feed reports degradation; there the responder proposes a failover as the runbook describes. Both patterns are rows in the correlation table of `references-card-declines.md`, a fictional example in Anthropic's oncall-kit repository.